**Newest EFS list version: checks after a 404 or empty result**

The newest eligibility list version for Enterprise Frontier Safeguards (EFS) is requested through the Claude API, and the request can return a 404 error or an empty `data` list. Unless your customers apply to Anthropic directly, check two things. The credential must not come from your internal organization. Your organization must also be approved to offer EFS and have accepted the EFS terms, since the download needs both. Ask your Anthropic account team if the error persists or the list is empty.